**Q: I'm new to Skills over MCP. I have the metadata for a skill, but how do I get the actual text of its instructions?**

The MCP Skills extension serves skill files through the existing Resources method `resources/read`. Put the file's URI in `params.uri`, whether the file is `SKILL.md` or a supporting file:

```json
{
  "jsonrpc": "2.0",
  "id": 3,
  "method": "resources/read",
  "params": {
    "uri": "skill://code-review/SKILL.md"
  }
}
```

This example uses protocol revision `2026-07-28` or later and omits the required `_meta` request metadata for brevity. The result holds a `contents` array whose items carry `uri`, `mimeType` (such as `text/markdown`) and `text`, plus `resultType: "complete"`, `ttlMs`, and `cacheScope`. Reading `SKILL.md` does not by itself activate the skill; the host must route the read through its skill-loading path.